Long interviews pile up in a genealogy-research assistant, so its home-made history manager shortens old turns and adjusts the instructions as the topic changes. The developer wants a design that survives a move to Claude Fable 5.2.

Claude Fable 5.2 runs a prefix check: a request that sends a `thinking` block back gets a 400 error if the `system` prompt, `tools` or earlier messages changed. Code that builds the Messages API `messages` array itself passes by keeping the history append-only and freezing `system` and `tools` for the session. Instruction and tool changes go into mid-conversation system messages, on the platforms where they're available. To trim context, replace the home-made shortening with server-side compaction or context editing. Test against `claude-fable-5-2` for prefix check failures before switching production traffic, so that leftover edits surface early.